**Q: I look up channels by `slack_channel_id` from Claude Tag source objects, but one source had no such field. What did I hit?**

If the source pointed at a channel, it was `slack_grid_channel`. A source object names the level that a setting's value comes from, and in the Claude Tag API (beta, available only to Claude Enterprise organizations) three types refer to channels. `slack_channel` is the channel itself, and `slack_parent_channel` is the parent of a code channel, which is a channel started from another one. Both use `slack_channel_id`. `slack_grid_channel` is the same channel set up under another workspace of its Enterprise Grid, and it has a `slack` field holding Slack's own `workspace_id` and `channel_id`. Branch on `type` first. Where a type has an ID field, that field is never `null`.